Database and chat history metrics in Claude for M365 carry browser details to Anthropic. The browser's family is included on metrics for a database that is created, opens slowly, opens without its tables, or refuses to open, for a page that stops using a database until the page reloads, and for a failed operation on saved chat history. Two of these cases, a database that refuses to open and a page that stops using one, also carry the browser's major version.